Out of habit, Lena creates every Kubernetes Secret in one of two ways: she writes a YAML file and runs `kubectl apply`, or she types the value inline with `--from-literal`. She is deploying Claude Code's self-hosted Agent Proxy in a pod and is about to store its key the same way.

Neither method should be used for the Agent Proxy key, or for any private key. By default, `kubectl apply` copies the value into an annotation, so the key ends up in a second place besides the Secret's data. `--from-literal` puts the value on the command line. The approach to use instead reads the key in her own terminal without echo and pipes it into `kubectl create secret generic` through `--from-file=agent-proxy-key=/dev/stdin`, which creates a new Secret containing only the key.